# Reference: category keywords for `search_mcp_registry`

`search_mcp_registry` is a tool described in the cowork-plugin-customizer skill, which belongs to the cowork-plugin-management plugin in Anthropic's knowledge-work-plugins repository. The tool looks through the MCP directory for available connectors (MCP servers). A call passes an object with one array, `{ "keywords": ["array", "of", "search", "terms"] }`, and at most 10 results come back.

To fill that array, the skill's MCP reference assigns search keywords to twelve tool categories:

| Category | Search keywords |
|---|---|
| `project-management` | `["asana", "jira", "linear", "monday", "tasks"]` |
| `software-coding` | `["github", "gitlab", "bitbucket", "code"]` |
| `chat` | `["slack", "teams", "discord"]` |
| `documents` | `["google docs", "notion", "confluence"]` |
| `calendar` | `["google calendar", "calendar"]` |
| `email` | `["gmail", "outlook", "email"]` |
| `design-graphics` | `["figma", "sketch", "design"]` |
| `analytics-bi` | `["datadog", "grafana", "analytics"]` |
| `crm` | `["salesforce", "hubspot", "crm"]` |
| `wiki-knowledge-base` | `["notion", "confluence", "outline", "wiki"]` |
| `data-warehouse` | `["bigquery", "snowflake", "redshift"]` |
| `conversation-intelligence` | `["gong", "chorus", "call recording"]` |

Most lists combine product names with a generic term, such as `tasks`, `code`, `email`, `design` or `crm`. The `chat`, `documents` and `data-warehouse` lists contain only product names. Two keywords appear in more than one category: `notion` and `confluence` belong to both `documents` and `wiki-knowledge-base`.

A search for a chat connector would therefore be written as follows:

```json
{ "keywords": ["slack", "teams", "discord"] }
```